The rate-limits reference in the team-chat skill of the partner-built Zoom plugin, found in Anthropic's knowledge-work-plugins GitHub repository at `partner-built/zoom-plugin/skills/team-chat/references/rate-limits.md`, states that Zoom rate limits vary by endpoint and by account. A rate limit is a cap on how many requests an integration may send before it is throttled. The reference gives no fixed figure, and it names those two variables, endpoint and account, as what the limits depend on.